# How to hand Claude Code a hard problem and come back later

These steps suit an investigation that Claude should carry out while you do something else, such as hunting for a security vulnerability.

1. **Decide how hard the problem is.** Effort controls how long Claude thinks, and `/effort` sets it in the session. A flaky test, a bug in unfamiliar code, or a schema change where every reader of the old shape must be found calls for `/effort high` or `/effort xhigh`. Claude then examines more edge cases and verifies more of its work, which takes extra time and tokens.

2. **Choose `max` only if the problem earns it.** The `max` level is meant for hard problems that Claude works through without you, and a vulnerability hunt qualifies. On an ordinary task it tends to overthink, leaving you with a more expensive answer that may be no better than the one from `high`.

3. **Know what your absence does to the prompt cache.** The prompt cache discounts the re-reading of old context while it is warm, and once it expires that re-reading is full price. It lasts about an hour on a subscription and five minutes on an API key, cloud provider, or usage credits. Any subagents that Claude delegates to get five minutes unless you change that.

4. **Expect a summary after a long pause.** If you are on the one-hour cache and the idle session holds about 200K tokens or more, Claude Code can compact it, and you pick up from a summary of the conversation.

5. **Ask whether you still need the history.** If the findings are in hand and the next task is unrelated, open a fresh session, which costs less than continuing from the summary.